Fatima wrote a validation rule that expects every storage identifier to begin with the same prefix. It passed for one team, then rejected the values from a team working through Claude Platform on AWS, which looked like Amazon resource names.

Both forms are correct. In the `anthropic_beta_external_storages` data source of the Anthropic Terraform provider (public beta), an External Storage `id` starts with `estrg_`. The exception applies through Claude Platform on AWS: storage whose `provider_config.type` is `aws` has its bucket ARN as its ID instead.

```
arn:<partition>:s3:::<bucket_name>
```

In that pattern, `<partition>` is the partition of the bucket's region and `<bucket_name>` is the bucket's name. Fatima's rule has to accept this ARN form alongside the `estrg_` prefix if it is to cover both teams.